`aws_iam_role_policy.maintenance` attaches `anthropic-maintenance` to the maintenance role of a customer-held Enterprise Frontier Safeguards (EFS) S3 bucket. Under `slab/`, `media/`, `slab-manifest/` and their `safeguards-data/` counterparts, it allows:

```hcl
Action = [
  "s3:GetObject",
  "s3:GetObjectVersion",
  "s3:PutObject",
  "s3:DeleteObject",
  "s3:AbortMultipartUpload",
  "s3:ListMultipartUploadParts",
]
```

`s3:DeleteObject` is a soft delete; the policy grants neither `s3:DeleteObjectVersion` nor `s3:ListBucketVersions`. It reads the bucket configuration and uses `kms:GenerateDataKey` and `kms:Decrypt` only through S3. `s3:ListBucketMultipartUploads` is granted so that a later use needs no update, although Anthropic did not call it when the file was written.